**Before I let anything change my campaigns, I'd like to know where my money is going. What reports and diagnostics come with Adspirer Search Ads?**

Adspirer Search Ads, the paid search plugin on the Claude marketplace for Google Ads and Microsoft Advertising (Bing Ads), includes three kinds of analysis according to its listing. There are wasted-spend audits. There is reporting on ROAS (return on ad spend), CPA (cost per acquisition) and CPC (cost per click). And there are Quality Score diagnostics. Together these address wasted budget, the return and cost of the campaigns, and the Quality Score metric.